**Splitting document analysis between Claude Haiku 5.5 and Claude Opus 5.5**

A sub-agent is a model call that handles one piece of a larger job and hands its result to another model. The Claude Cookbook recipe "Using Haiku as a sub-agent" (published March 13, 2024) applies the idea in Python to Apple's four quarterly financial statements for fiscal 2023. The question is how net sales changed from quarter to quarter and what contributed to the changes.

The work runs in two stages. First, Claude Haiku 5.5 sub-agents pull the relevant information out of the PDFs concurrently, and their outputs are merged into one text. Second, that text and the user's question go to a more powerful model, Claude Opus 5.5, which writes the final answer.

Within the merged text, every extraction is enclosed in an XML-style tag that carries its quarter as a label. The first-quarter extract looks like this in outline:

```
<info quarter="Q1"># Apple Inc. Earnings Extract – Q1 FY2023
...
</info>
```

The recipe's sample run shows what the second stage adds. Claude Opus 5.5 drew the four extracts together into an analysis that spans all the documents, with a table of quarter-over-quarter (QoQ) and year-over-year (YoY) changes:

| Quarter | Net sales | QoQ | YoY |
|---|---|---|---|
| Q1 FY23 | $117,154M | n/a | (5.5%) |
| Q2 FY23 | $94,836M | (19.1%) | (2.5%) |
| Q3 FY23 | $81,797M | (13.7%) | (1.4%) |
| Q4 FY23 | $89,498M | +9.4% | (0.7%) |

Claude Opus 5.5 also pointed out that the four quarterly figures sum exactly to the reported full-year total of $383,285M.